Every call from a real estate listing assistant to the brokerage's remote tool server needs a login. The developer has finished the OAuth sign-in and holds an access token, but hasn't worked out where Claude's request should carry it.

With the MCP connector, a beta feature that lets the Messages API reach remote Model Context Protocol (MCP) servers without a separate client, the token belongs to the server's own entry in `mcp_servers`, under `authorization_token`:

```json
{
  "mcp_servers": [
    {
      "type": "url",
      "url": "https://example-server.modelcontextprotocol.io/sse",
      "name": "authenticated-server",
      "authorization_token": "YOUR_ACCESS_TOKEN_HERE"
    }
  ]
}
```

The request also needs a matching `mcp_toolset` in `tools`, and the connector's beta header is `mcp-client-2026-11-21`. The application finishes the OAuth flow before calling the API and refreshes the token when needed. For how the flow itself works, the Authorization section of the MCP specification gives the details.